Once no-change rebuilds of a generated artifact differ by more than a plausible single-edit effect, a developer tuning a Claude-powered app against an eval has to change the setup. Re-running the eval more often on the same build is no help, because that build's randomness is already fixed. One option is to tune something nearer to the score. The other is to generate the artifact K times for each variant and compare the averages across those builds, known as build-pooled means.